**I normally edit the app code directly as I try each Claude API speed setting. Is that fine for a big eval-driven comparison?**

Hold off on those edits. While a measured latency-optimization search is running, which means many changes are being weighed against each other on an eval, experimental settings stay in the test runner or behind a flag. That covers sweep settings such as model, effort and thinking, along with the other changes under test. Application comes afterward and covers the chosen result's changes. Apply them one change at a time as uncommitted edits, or prepare a separate patch file for each if the person who approves the work is away. Commit only once that person agrees.